**Do I have to opt in to something before defining an agent?**

*First week with Claude Managed Agents here! I want to define a code-review agent once and reuse it across many sessions. A coworker says there's some flag or version string my requests need, but she couldn't remember what it was.*

She means the beta header, and its value is `managed-agents-2026-04-01`. Agent configurations, the reusable and versioned definitions that bundle a model, system prompt, tools, MCP servers and skills, are in beta on every model, and using them requires that header. A beta header is how Claude Platform gives access to experimental features before they join the standard API. Copy the value exactly, including the full date suffix `2026-04-01`. It is required whichever Claude model powers your code-review agent.